**Q: Someone told me I can ask Claude, through the Small Business plugin, for a list of Expensify expenses that are missing receipts. Is that true?**

It is. The report-builder skill in Anthropic's Small Business plugin treats receipt substantiation, meaning whether a receipt backs up an expense, as a first-class filter in Expensify. Its own example is "expenses over USD 75 with no receipt attached", which it calls a real query and a useful report.

The skill describes Expensify as read-only search. What can be searched covers expense reports, individual expenses, invoices, trips, totals grouped by category, and approval-state statuses.